Printing the whole response object gives users of a thesis-formatting command-line tool a dump of blocks, when all they want is the summary Claude Fable 5.1 wrote after reading their files.

A response's `content` is a list of blocks of different types, and it can include thinking blocks as well as text. Once the Python tool loop has ended, meaning `response.stop_reason` was something other than `"tool_use"`, the variable `response` holds the last reply. The final answer can be taken from its first block whose type is `text`:

```python
print(next((block.text for block in response.content if block.type == "text"), ""))
```

The generator skips blocks of other types, and `next` returns the first match. The second argument, `""`, is the fallback: if the last response has no text block, the expression yields an empty string.